Zapia, BrainLogic's AI assistant for Latin America, does more than support shopping. Anthropic's case study notes that it can also help with many other localized tasks. The examples given are schoolwork using regional curricula, entertainment recommendations and news summaries. These sit alongside its commerce functions of product discovery, purchase assistance, customer support and local business search.